To subscribe to a single participant's video stream in Zoom RTMS, or to unsubscribe from it, the client sends message type 28 and the server answers with type 29. To ask for the stream to shut down gracefully, the client sends type 21 and the server answers with type 22. The partner-built Zoom plugin for Claude names the first pair `VIDEO_SUBSCRIPTION_REQ` and `VIDEO_SUBSCRIPTION_RESP` and the second pair `STREAM_CLOSE_REQ` and `STREAM_CLOSE_RESP`, all within `RTMS_MESSAGE_TYPE`.